**Q: After the clinical-trial-protocol skill runs its sample size calculation, I see several totals. The dropout-adjusted one is what we enroll to, right?**

Yes. In Anthropic's clinical-trial-protocol skill (life-sciences repository), the final enrollment target is `adjusted_n_total`, the total adjusted for dropout. The skill tells Claude to show a "Calculating Sample Size" notice before running the calculator. After a successful run, Claude reports the sample size per arm (`n_per_arm`), the unadjusted total (`n_total`) and the dropout-adjusted total (`adjusted_n_total`), then repeats the adjusted figure as the final enrollment target. The completion message says these results will be incorporated into Section 9.2 (Sample Size Determination) of the protocol.